**Per-message effort in the Python SDK**

Per-message effort (Claude API, beta) is called through `client.beta.messages.create`, with the beta name in `betas`. This request to Claude Opus 5.6 holds top-level effort at `high` and answers a routine follow-up at `low`.

```python
client = anthropic.Anthropic()

response = client.beta.messages.create(
    model="claude-opus-5-6",
    max_tokens=4096,
    output_config={"effort": "high"},
    messages=[
        {"role": "user", "content": "Plan a migration from SQLite to PostgreSQL in three short steps."},
        {"role": "assistant", "content": "1. Export the SQLite data. 2. Create the PostgreSQL schema. 3. Import the data and verify row counts."},
        {"role": "system", "content": [], "output_config": {"effort": "low"}},
        {"role": "user", "content": "Summarize the plan in one sentence."},
    ],
    betas=["mid-conversation-output-config-2026-07-01"],
)
```